**Sorting Claude models by list price and postponing the priciest seems a fair way to trim my screening round. Any objection?**

List price is never the criterion. The quick first pass of a model x effort x thinking latency sweep runs on the task subset fixed in your written decision rules: stratified, large enough for the chosen percentile, with the hardest tasks kept.

When that pass can't hold every configuration, put off the ones with the highest measured cost and seconds per task. Keep each model in at its default settings as well, so that no model is left out whole. Cutting by list price would break both rules, since it ignores your measurements and can remove an entire model.